**Three clouds and a plan to connect them all**

A museum-ticketing company runs on an AWS account, a Google Cloud project and an Azure subscription. Its platform lead, Ingrid, wants each one tied to the company's Anthropic organization, and she had planned to email support a spreadsheet of IDs.

Claude Platform handles this with linked cloud accounts, which an admin sets up in the Verification Portal. All three of Ingrid's types can be linked there.

Two limits shape her plan. An account can be linked in only one place at a time, so she can't attach the same AWS account to two of the company's organizations. Each organization also has a maximum number of accounts that it can link on each cloud. At that maximum the portal says "Account limit reached", and linking more takes the account team or Anthropic support.